**Studying workflow types and how they compare with agents**

Parallelization, chaining and routing are three kinds of workflow that each receive a lesson on Claude Academy for people building with the Claude API. After them come lessons on agents and tools and on environment inspection, then one that sets workflows against agents. Someone weighing a workflow versus an agent can find all of this in "Agents and workflows", a module of the course "Building with the Claude API".